**Q: Who, technically, is the caller when our Linked billing back end hits the Claude API? And can we reuse the account from our other app?**

The caller is a service account, a non-human account in your Claude organization. For Linked billing, which is in beta, you name one of them as the app's operator: on the app's **Client authentication** tab in the Claude Console, select it under **Operator service account** and click **Save**. No other account in your organization can bill your linked customers. Reuse isn't allowed if that account already operates your other app. Each app needs its own operator, so create a new service account and its federation rule for this one.